A meeting that takes place the same day gets a compressed form of preparation, and Claude is instructed to skip confirmation before producing it. The rep receives a company snapshot, the top signals for the account and 1-2 talking points. The result carries the label "[Quick Prep]". This same-day handling is one of the edge cases in the briefing guide for the weekly-prep-brief skill of the partner-built Common Room plugin.